**Archive Tunnel and the tunnel token**

Archive Tunnel in the Claude Tunnels API invalidates the tunnel token of the MCP tunnel that it archives. The request is `POST /v1/tunnels/{tunnel_id}/archive`, and the archival cannot be reversed. As with the rest of the Tunnels API, the endpoint is in research preview, requires the `anthropic-beta: mcp-tunnels-2026-06-22` header and may change without a deprecation period.